A developer joins a team that uses Claude through a cloud platform and asks what decides whether she can use it. In that setting, the decision rests with the team's cloud account. The access controls of that account, such as identity and access management (IAM), determine which people can use Claude. This rule is specific to using Claude on a cloud platform.